Skill and plugin security scanning is a capability that a custom role on the Claude Enterprise plan can grant or restrict. It gives members the ability to run a scan on skills and plugins when they're uploaded. The purpose of the scan is to catch possible security concerns. Custom roles apply only to members whose role is set to "Custom."